**Q: I always set `parentSettingsBehavior` in the device's `managed-settings.json`. Does that same placement hold for every Claude Desktop on third-party deployment?**

No. `parentSettingsBehavior` controls how the Claude Code policy and the Claude Desktop policy combine, and where you set it differs in two cases: Code sessions that get server-managed settings, when the Claude API is your provider, and Code sessions that receive `code` settings from a Claude apps gateway. By default those sessions ignore most keys in the device's Claude Code managed settings. If either case describes your deployment, follow the instructions for server-managed settings with the Claude API, or for code settings from a Claude apps gateway, instead of assuming the device file is the right spot.